# Design note: effort levels for a Claude Fable 5.2 orchestrator and its subagents

**Context.** The system has one orchestrating agent that handles difficult coding work and many subagents that each receive a narrow, well-specified job. All of them call Claude Fable 5.2 on the Claude API. The effort level (`low`, `medium`, `high`, `xhigh`, or `max`) determines the model's amount of thinking, its number of tool calls, its turn duration, and its token use, so we tune it for each role together with that role's prompt.

**Subagents run at `low`.** High-volume workloads, well-specified tasks, and quick back-and-forth suit this level, and fast, intelligent subagents fall in that group. Claude Fable 5.2 outperforms past models at `low` on coding evaluations. Anthropic's testing put its `low` scores near what Claude Fable 5.1 achieved at higher effort.

**Known risk.** Early stopping becomes more likely as effort drops on Claude Fable 5.2. Every subagent system prompt therefore includes text telling the model to finish the whole task. The same text is needed for any agentic role that we run at `medium`.

**The orchestrator runs at `high`.** Claude Fable 5.2 delivers most of its capability gain at this level. Moving from `medium` to `high` improved scores on most coding and knowledge-work evaluations that Anthropic tracks, and it costs more tokens and time. If our evals hold at `medium` for a class of tasks, those tasks move down.

**Rejected for now: `xhigh`.** Gains above `high` are uneven and vary by task. On Anthropic's internal coding evaluations, `xhigh` raised Claude Fable 5.2's scores slightly and used many more tokens. We will adopt it only for our hardest long-running coding and agentic work, and only after measuring a gain there.